An urgent need for more Claude API capacity goes to Anthropic support at support.claude.com, which is able to raise limits. The Console route for bigger rate limits or a bigger monthly spend cap is the Rate limits page (platform.claude.com/spending/rate-limits), where the control is **Request tier increase**. A Claude Platform on AWS user must hold the Claude Console Admin role and the `ListAccountRateLimitIncreaseRequests` and `CreateAccountRateLimitIncreaseRequest` IAM actions, and the button there is **Request higher limits**.